**What happened to "extra usage" in Claude Code? I only see "usage credits" now.**

It was a rename. Claude Code 2.1.144 (May 19, 2026) replaced the term "extra usage" with "usage credits" throughout the CLI's text, so both phrases refer to the same thing. The slash command followed suit, with `/extra-usage` becoming:

```
/usage-credits
```

The old name wasn't removed in that release. `/extra-usage` kept working after the change, so typing it out of habit still reached the command. When writing instructions for teammates, use `/usage-credits`, since it matches the wording the CLI adopted.